**Stating conditions, triggers and a pointer in one line**

An author who needs to tell the harness when a Claude Code plugin agent applies can fill in three parts: the conditions, a few scenarios phrased as prose noun phrases, and a reference to the worked scenarios in the body. Put together, they read:

```
description: Use this agent when [conditions]. Typical triggers include [scenario 1 phrased as a prose noun phrase], [scenario 2], and [scenario 3]. See "When to invoke" in the agent body for worked scenarios.
```

This is the frontmatter template from `triggering-examples.md`, a reference in the agent-development skill of Anthropic's plugin-dev plugin.